**Side by side: three ways to handle a growing Claude conversation**

Message threads, compaction and context editing all deal with long conversations on the Claude Platform, but they solve different problems and do not all combine.

| Feature | What it is for | Effect on cost | Works with message threads? |
| --- | --- | --- | --- |
| Message threads (beta) | Ending the resend of history while a thread lasts | None; the gain is lower time to first token | Not applicable |
| Compaction on demand | Compacting when you choose, such as between tasks | Can keep a prompt under a pricing threshold | No |
| Compaction at a token threshold | Compacting once the conversation reaches `trigger` (default 150,000) | Depends on where `trigger` is set | One form, on the Claude API, Claude Platform on AWS and Claude in Microsoft Foundry |
| Context editing | Token hygiene, meaning trimming unneeded tokens | Cost more than it saved on Anthropic's short run; no change on the long run | Mostly no |

Two rows deserve a closer look.

Threads leave the bill alone because the model reads the complete conversation whether or not your client uploaded it again. Every request in a thread should therefore keep `cache_control`.

Compaction matters most for Claude Haiku 5.5 on the Messages API. Once a prompt passes 100,000 tokens, with cache reads and cache writes included in the count, each token of that request is billed at 5 times the price, output as well. The default `trigger` sits above that line. Place it a little below 100,000 minus the biggest jump your prompt makes between requests, or compact between tasks before the prompt gets there. In Anthropic's test with 10,000-token turns, a `trigger` of 90,000 came out 70% cheaper per request than the default.